Replies in a mobile gardening app overflow the small card that displays them. The developer, using Claude Opus 5, turned the thoroughness setting down step by step, yet the answers did not dependably get shorter.

That setting is the effort parameter (`output_config.effort` in the Messages API). On Claude Opus 5 it governs the volume of thinking, and the visible length of the reply is a separate matter: changing effort does not reliably shorten responses. Length has to be requested in the prompt.

```python
# Python SDK
client = anthropic.Anthropic()

response = client.messages.create(
    model="claude-opus-5",
    max_tokens=4096,
    messages=[
        {
            "role": "user",
            "content": "When should I prune roses? Answer in two sentences.",
        }
    ],
    output_config={"effort": "medium"},
)
```

Effort remains useful to the app for other purposes. On Claude Opus 5, `low` and `medium` control token cost and response time wherever evals show quality holds.